`CMA_use_skills_from_a_repo.ipynb` is a Claude Managed Agents tutorial in anthropics/claude-cookbooks about skills that come from a mounted repository. They are discovered at session start in the repository's root `.claude/skills/` directory, and the agent has no `skills` field. The notebook covers the layout the scanner expects, the read-then-follow protocol, and three lifecycle rules: the skill cap, the single scan, and lazy nested discovery. Running it needs `GITHUB_TOKEN` set.